**Return values of `close_tab`, `list_tabs`, `new_tab` and `switch_tab`**

`close_tab` returns nothing, `list_tabs` returns a list of tab entries, and `new_tab` and `switch_tab` each return a single tab entry. These are the tab members (actions) of a driver for the browser toolset, which is in beta in the Anthropic Python and TypeScript SDKs. When one of the four succeeds, Claude reads only the `browser_state` block, which the SDK builds from the driver's state report.